The repeat run is the second half of testing a Security posture integration between the Compliance API Activity Feed and a security information and event management (SIEM) system. Once the read loop has stored the activity from a new attestation, a person's recorded statement about a security control, run the loop one more time. Its 4-hour look-back window overlaps the previous run, and this pseudocode step must skip the known `id`:

```text
for activity in page.data:
  if activity.id is not in stored_ids:
    store(activity)
    add activity.id to stored_ids
```

A correct loop stores no second copy of that activity.